Working over SSH on a remote box, a theater ticketing developer has a fresh CA file there but a browser on another machine. She assumes she must download the file before Anthropic can trust it. For the manual install of MCP tunnels on Claude Platform (research preview), pasting works too.

In the Claude Console, she opens the tunnel detail page, scrolls to **Certificates** and clicks **Add certificate**. One option is **Choose file**, which accepts `.pem`, `.crt` and `.cer` files, so `data/ca.crt` uploads as is. The other is to print the certificate in her terminal and paste the text:

```bash
cat data/ca.crt
```

The file to register is the certificate authority (CA) certificate, against which Anthropic verifies the proxy's inner TLS handshake. As soon as a certificate is registered, the **Needs certificate** badge next to the tunnel's name disappears.